A volunteer coding a book club's call page, Kwame can see himself on screen, but nothing appears when other members arrive. Some of them also keep their cameras off, and he wants to draw only those who have video running.

The partner-built Zoom plugin in Anthropic's knowledge-work-plugins GitHub repository handles this in its Custom Video guide for the Zoom Video SDK on the web. The client listens for the `user-added` event and loops over the users in the payload:

```javascript
client.on('user-added', (payload) => {
  payload.forEach(async (user) => {
    if (user.bVideoOn) {
      await renderParticipantVideo(user.userId);
    }
  });
});

async function renderParticipantVideo(userId) {
  const container = createVideoContainer(userId);
  await stream.renderVideo(container, userId, 640, 360, 0, 0, 2);
}
```

The `user.bVideoOn` check means that only participants with video on are rendered. Each of them gets a container and is drawn at 640x360 and quality 2, on a quality scale of 1 to 4.